Choosing how to authenticate does not finish the configuration of Claude Desktop on 3P with Google Cloud's Agent Platform, the service formerly called Vertex AI. The deployment also needs a list of models, each written as a publisher model ID such as `claude-sonnet-5`. Administrators must supply that list, and the configuration key that holds it is `inferenceModels`.